Making an agent's insights visible to a team as shared work is the role that one claude.com marketplace listing assigns to Slack. In the listing's account, Slack becomes the interactive layer where this happens, and the means is embedded Slack-native search and messaging intelligence. The claim is made for the Slack plugin, which connects Claude Cowork to a Slack workspace.